**Only reset tokens can change a password**

Changing a password in the authentication example of Anthropic's "Scaling agentic coding across your organization" takes a token whose `type` claim equals `reset`; any other type is refused with "Invalid token type". A refused token ends the attempt with `AuthenticationError("Invalid or expired reset token")`. An accepted one leads to three operations on the new password:

```python
self._validate_password(new_password)
password_hash = bcrypt.hashpw(new_password.encode('utf-8'), bcrypt.gensalt()).decode('utf-8')
self.db.update_password(token_data['user_id'], password_hash)
```

In the sample `AuthSystem` class, the type check is in `_verify_reset_token`, and the exception and update are in `reset_password`.